**Questions and answers on requesting a listener from the email-agent demo**

These answers describe the listener-creator skill in the email-agent demo of Anthropic's claude-agent-sdk-demos repository. A listener is a TypeScript file that runs when a chosen event occurs.

*What happens if a request is vague?*
Claude asks clarifying questions first: who the sender is and which keywords matter, what action should follow, and how urgent it is. It then chooses an event type, most often `email_received`, uses the Write tool to create the file in `agent/custom_scripts/listeners/`, returns a reference to the new listener, and checks with the user that it fits their intent.

*Will every listener call an AI model?*
No. Simple filtering is used instead when the test is an exact sender or recipient, a basic pattern on an email field such as "from specific domain", or an identity-based trigger like all emails from one person.

*What if the request concerns a time of day and not an incoming email?*
Daily summaries and weekly reports use a scheduled listener. Its config contains `event: "scheduled_time"`, and its handler gets a timestamp in place of an email:

```typescript
export async function handler(
  data: { timestamp: Date },
  context: ListenerContext
): Promise<void> {
  await context.notify("Good morning! Your daily summary...");
}
```

*Does creating that file set the time it runs?*
It does not. A scheduled listener needs cron scheduler configuration outside the listener file, so a request for a "daily email summary at 9am" still requires the schedule to be set up separately in the scheduler.